**Q: If I create an admin key for our Claude Console automation, is it "mine" or the company's? And when is a key the right call over a token?**

A Console Admin API key belongs to the organization, not to you or any other individual. It's a stored secret that a program uses to manage the Claude Console organization.

Two situations call for it:

- an automated job that has no identity provider
- a tool that accepts a key and nothing else

Outside those, look at a token with the `org:admin` scope, which is short-lived and acts as a person or a service account. It fits someone at a terminal, or a job whose platform does have an identity provider.